# Test plan: checking a stream parser against web fetch events

A client that streams Claude Messages API responses with the web fetch tool enabled has to handle fetch events in the same stream as text. This plan defines three tests using a recorded fixture.

**Fixture** (the data of three events, in arrival order):

```json
{"type": "content_block_start", "index": 1, "content_block": {"type": "server_tool_use", "id": "srvtoolu_xyz789", "name": "web_fetch"}}
{"type": "content_block_delta", "index": 1, "delta": {"type": "input_json_delta", "partial_json": "{\"url\":\"https://example.com/article\"}"}}
{"type": "content_block_start", "index": 2, "content_block": {"type": "web_fetch_tool_result", "tool_use_id": "srvtoolu_xyz789", "content": {"type": "web_fetch_result", "url": "https://example.com/article", "content": {"type": "document", "source": {"type": "text", "media_type": "text/plain", "data": "Article content..."}}}}}
```

**Test 1: order.** The parser first sees a `server_tool_use` block open with the name `web_fetch`; this block records the call to a tool that Anthropic runs. The URL follows in the `partial_json` field of an `input_json_delta`. The `web_fetch_tool_result` block opens next, and the remainder of the response comes after it. Assert that the parser accepts this sequence.

**Test 2: silence.** Insert a delay between the second and third events. A real stream pauses at that point while the content is retrieved, so the parser must keep waiting and must not report a failure.

**Test 3: pairing and content.** Assert that the result's `tool_use_id` equals the `id` of the earlier call, `srvtoolu_xyz789`. Assert also that the parser reads "Article content..." straight from the third event. The fetched document is already inside that `content_block_start`, at `content_block.content.content.source.data`.